A robotics developer has labeled street scenes in a folder on his workstation and has found a second collection on Hugging Face Hub. The two use different annotation layouts, and he also has to hand a copy to a colleague in a widely used format.

The core data skills of the FiftyOne plugin, listed in the Claude plugin marketplace, handle both directions. They import datasets from local directories or from Hugging Face Hub, with support for COCO, YOLO, VOC, KITTI and more. They also export datasets to popular formats. FiftyOne is Voxel51's open-source platform, and the plugin is driven by natural language, so the local import can begin with a prompt like this:

```
Import my dataset from /path/to/data into FiftyOne
```

Because these are dataset operations, the FiftyOne MCP Server (`fiftyone-mcp`) must be running.